Oyelaran looks after a budgeting assistant that still runs on TypeScript Agent SDK 0.2.x. A previous developer pasted Claude's last answer into every new message so that follow-ups like "double it" would make sense.

The workaround was not needed. Sessions in the V2 session API persisted context across exchanges. Calling `send()` again on the same session and iterating `stream()` again continued the conversation, and Claude, here `claude-opus-4-7`, remembered the previous turns:

```typescript
await using session = unstable_v2_createSession({
  model: "claude-opus-4-7"
});

await session.send("What is 5 + 3?");
for await (const msg of session.stream()) {
  // handle turn 1
}

await session.send("Multiply that by 2");
for await (const msg of session.stream()) {
  // handle turn 2
}
```

V2 is no longer supported and was removed in TypeScript Agent SDK 0.3.142. After upgrading, Oyelaran would pass an `AsyncIterable<SDKUserMessage>` to `query()` for multi-turn conversations.